**L'Oréal and the problem behind its conversational analytics system**

Conversational analytics is a way of working with data in which employees ask questions in natural language and receive accurate insights in return. L'Oréal adopted it using Claude, as recounted in the Claude Platform customer case study "L'Oréal advances conversational analytics with Claude."

The case study calls L'Oréal the world's largest cosmetics and beauty company. It operates in over 150 countries and holds a portfolio of 37+ international brands covering skincare, haircare, makeup and fragrance. The company is positioning itself as a Beauty Tech leader, which for L'Oréal means pairing research and innovation with AI, data and digital capabilities.

Generative AI work at L'Oréal began in 2023, following years spent developing and deploying traditional AI applications. The company needed to democratize AI across a global workforce without giving up security, governance or business value. One key challenge concerned data access: employees had to be able to reach and analyze data without technical expertise and without a custom dashboard being developed for each inquiry.

Meeting that challenge called for sophisticated reasoning on complex analytical and financial tasks, which involve math, coding and SQL generation. L'Oréal also had broader aims. It sought to eliminate repetitive tasks so that employees could concentrate on higher-value work, and it wanted to accelerate time-to-market, gain market share and speed formulation research.

The Claude-based system changed how one-off questions get answered. An employee with an ad-hoc data question can now ask it directly in natural language, where building a custom dashboard for that question was the earlier route.